**Q: My cost model adds prompt tokens and reply tokens together and multiplies by one rate. Close enough?**

That will be off, because the Claude API prices the two directions differently. On these three models, an output token (text that Claude generates) costs five times as much as an input token (text that you send):

| Model | Input per 1M tokens | Output per 1M tokens |
|---|---|---|
| `claude-opus-5-6` | $4.00 | $20.00 |
| `claude-sonnet-5-6` | $2.00 | $10.00 |
| `claude-haiku-5-5` | $0.10 | $0.50 |

Track the two counts separately. On `claude-opus-5-6`, for instance, 1M input tokens plus 200K output tokens comes to $4.00 + $4.00, so the much shorter output accounts for half of the total.